`go install` builds the Claude Platform `ant` CLI from source, and it requires Go 1.26.11 or later:

```bash
go install github.com/anthropics/anthropic-cli/v2/cmd/ant@latest
```

The command places the binary in `$(go env GOPATH)/bin`. If that directory isn't on your `PATH` yet, add it:

```bash
export PATH="$PATH:$(go env GOPATH)/bin"
```

This is one way to get the latest CLI version, which an `org:admin` sign-in to a Claude Console organization needs.